**HTTP hooks with a proxy and the Bash sandbox**

Teams that have the Bash sandbox turned on and use HTTP hooks had a configuration step to take with Claude Code 2.1.339. That release, from December 7, 2026, altered the way such hooks are sent behind a company proxy, and also on a self-hosted runner started with `--proxy-authorization-*`. The step is identical in either case: take the host of every hook and add it to `sandbox.network.allowedDomains`.